**Can I give Claude Tag a list of five people it should answer in #finance and have it ignore everyone else there?**

There is no per-channel responder allowlist. The restriction toggle governs who can invoke Claude across the Slack workspace, in channels and DMs alike, and it can't be narrowed to named people for one channel.

An Owner finds the toggle under **Claude's access > Channels > Slack**, on the **Advanced** tab under **Access**. On Enterprise it is **Restrict to roles with Claude Tag access**, and on Team it is **Restrict to your organization**. It's off by default, which lets anyone in the connected workspace use Claude. On Team, it doesn't always require sign-in in Slack Connect channels.